**I just installed a Claude Code plugin, and its hook keeps failing with `/bin/sh: node: command not found`. Did the plugin install badly?**

That message is about Node.js: the shell running the hook's command can't find a program named `node`. You have two possible fixes. If Node.js isn't on your machine, install it. If you already have it, add it to the `PATH` of the terminal you start `claude` from. `PATH` is the list of directories a shell searches for commands, and the terminal that matters for this fix is the one that launches Claude Code, so check it there.